**`mcp_egress_blocked_error`**

`mcp_egress_blocked_error` is one of the error types that a Managed Agents deployment run (beta, Claude API) can carry. It indicates that an MCP server host used by the deployment's agent is blocked by the environment's network policy. Such a run has no session, so `session_id` is null while `error` holds the type and a `message`.

```json
"error": {
  "type": "mcp_egress_blocked_error",
  "message": "message"
}
```